Classifier refusals in Managed Agents, in beta on the Claude API, occur when a safety classifier declines a request. They end the agent's turn, and the session goes idle. The models they apply to are:

- Claude Fable 5.2, Claude Fable 5.1, Claude Fable 5
- Claude Opus 5.6, Claude Opus 5.5, Claude Opus 5
- Claude Sonnet 5.6, Claude Sonnet 5.5
- Claude Haiku 5.5

The list includes no Claude Mythos model.